Code sessions that run on an SSH host or in WSL are left alone by default when Claude Desktop on third-party (3P) deletes idle sessions under `codeSessionRetentionDays`. An administrator can include them, but the cleanup never removes files on the host or in the WSL distribution: worktrees and Claude Code's transcripts remain there. Users get no warning, and a deleted session can't be restored. On version 18.19841.0 or later, the setting that includes them is `codeSessionRetentionIncludeSshAndWsl`, set to `true`.